**Should I hand-roll timing wrappers around every Claude call to get them into our traces?**

*We wrote our own wrappers for another vendor's client and I'd rather not repeat that work.*

Check the built-in support first. The Anthropic SDK works with OpenTelemetry: it can trace the requests that it sends and the tool uses that its tool runner runs, and it emits a span (one recorded operation within a trace) for each. Those spans travel to your observability platform through your application's OpenTelemetry exporter. When you view them there, they sit nested inside your application's own traces. The SDK uses the tracer provider that your application registers, which is the OpenTelemetry object that creates spans and passes them to the exporter, so your SDK calls stay the same.